An administrator who wants to stop Claude Code from running header-generating commands for plugin marketplaces has two routes in managed settings. One is to set `disableCommandPluginSources` to `true`. The other is `allowManagedHooksOnly`, which also stops these `headersHelper` commands, except when `disableCommandPluginSources` has been explicitly set to `false`. Whichever route produces the block, a marketplace declared by the managed settings themselves is exempt and its command keeps running.